**Should every tool be deferred when using Claude's tool search?**

*Since `defer_loading` saves tokens, I plan to set it on all my agent's tools. Any downside?*

There is one. Tool search keeps a tool's definition out of what Claude reads until Claude looks that tool up, and `defer_loading` marks the tools handled this way. The lookup must happen before Claude can use a deferred tool, so you give up a little speed in exchange for fewer tokens. For a tool Claude needs in almost every request, that trade doesn't make sense, so leave `defer_loading` off it. Anthropic's suggestion is to keep your 3 to 5 most-used tools loaded and let Claude search for the others.